# Briefing: Anthropic's Blueprint for Commerce Agents

**What was released.** Anthropic launched a blueprint to help companies build commerce agents on Claude. In the blueprint, these are AI agents that help customers shop or help merchants run a store. The package holds harnesses, patterns and guardrails, which Anthropic describes as what an engineering team needs to have a commerce agent running in days. At launch it came with a live demo for each vertical and an engineering deep-dive explaining how it was built. Anthropic described the release as arriving just in time for holiday season planning.

**What it covers.** Two reference implementations sit at the center of the blueprint: a shopping agent and a merchant agent. They are provided for four kinds of platform:

- retail
- travel
- telecom
- ticketing

A Claude Code plugin is also included to help teams get started.

**Results Anthropic reports.** In the announcement, titled "Building commerce agents with Claude," Anthropic cited two figures from retailers that run shopping agents on Claude. Those retailers have seen carts up to 35% larger, and they have seen shoppers 60% more likely to complete a purchase. The cart figure is stated as an upper bound ("up to"), and both numbers are Anthropic's own claims.

**Who else is involved.** Companies can work with Anthropic's solutions and ecosystem partners. The announcement names Accenture, Mastercard and Visa as examples and says that they are working with Anthropic to enable clients and merchant communities to make use of the blueprints.